**Q: I assumed MCP Tasks and server notifications were handled by two different groups. Which one defines how a server tells a client that something changed?**

A single group covers both. The Tasks and Events working group of the Model Context Protocol (MCP) continues the development of Tasks and also defines how servers push state change notifications. It is led by four people: Clare Liguori, Peter Alexander, Luca Chang, and Caitie McCaffrey. If you go looking for it on Discord, keep in mind that Tasks and Events has no channel listed yet, although it is one of the active MCP working groups.